Choosing a severity scale or toxicity table for a trial is a decision to be made together with the study Medical Monitor, and many such tables exist that adapt to different study designs. Once a grading system is defined in the protocol, the study clinician applies it to every adverse event, and the protocol explains how severity is graded. These instructions come from subsection 8.3.3.1, Severity of Event, of the NIH/FDA Phase 2 and 3 protocol template in the clinical-trial-protocol skill in Anthropic's anthropics/healthcare repository.